The Markdown to Word plugin in the Claude marketplace includes two components. The first, Pagespool for Pandoc, connects to api.pagespool.com. The second is named markdown-to-word and is described as being for cases where someone wants text as an editable Word document or as an EPUB book. The plugin is made by Pagespool.